`managed-settings.json`, `settings.json` and `settings.local.json` are the three files that the Claude Code settings examples README names for local testing. The README, in the `examples/settings` folder of the anthropics/claude-code repository, recommends applying a configuration to one of these files and testing it locally before the configuration is deployed to an organization.